**Discovery timing for plugin components**

Discovery timing, as Anthropic's plugin-structure skill describes it, covers when a Claude Code plugin's components (commands, agents, skills, hooks and MCP servers) come into effect. At installation, the components register with Claude Code. On enabling the plugin, they become available for use. A restart is not required, and changes take effect on the next Claude Code session.